An outdated price or case study number can end up in a sales proposal when more than one version of a file exists. The risk arises in decks made by Claude because it gathers numbers from multiple documents simultaneously. The safeguard is a manual check ahead of sending or presenting: compare the pricing slide and every cited result in Claude's deck with the original files in Google Drive.